Sending the wrong kind of key and sending a failing key of the right kind lead to different statuses on Anthropic's Compliance API. The first mistake, such as using a Developer API key (`sk-ant-api03-...`), yields a 404 with the bare message `Not found` on most endpoints. The second involves a Console Admin API key or a Compliance Access Key that does not authenticate. Whichever endpoint receives such a key, the status that comes back is 401 Unauthorized.